Counterparty monitoring, as Anthropic's guide "The AI investment firm" describes it, is handled by scheduled agents. These agents watch ratings, spreads and news on prime brokers, exchanges, custodians and other counterparties, and they do so through credit-data connectors. The guide places this work in the middle-office risk management use case of validating models and monitoring counterparties.